**Headers of Delete Skill Version**

Delete Skill Version, the Claude API endpoint `DELETE /v1/skills/{skill_id}/versions/{version}` in the beta API reference, accepts three headers that are each marked optional:

- `anthropic-version`, a string
- `anthropic-beta`, an array of AnthropicBeta values
- `anthropic-workspace-id`, a string

Of the three, `anthropic-beta` is the only array.